An in-house lawyer who wants to find a contract or a matter by asking in plain language, produce a status summary or report, or get an answer drawn from the team's own legal knowledge base can do so inside Claude. The marketplace entry that offers this is LawVu, a platform for corporate legal teams, which says it links Claude to the team's everyday operational data so the user stays in Claude throughout.